Rewriting a self-hosted worker from Go into Python, or the reverse, does not change how long a hung MCP call lasts. In the Claude Managed Agents beta, a call to a wrapped MCP server that hangs with no MCP client timeout in place needs 325 seconds to become an error tool result under both SDKs. The timing matches because the two SDKs depend on the same fallback, or backstop: the worker's tool call limit.